On Monday mornings, the founder of a meal-kit support agent wants a panel showing the customers who most recently connected an account. The developer's draft downloads every record, sorts by date in memory, and keeps the top few.

Those records are vaults in Claude Managed Agents (beta, header `managed-agents-2026-04-01`). Each vault is one end user's collection of third-party credentials. Listing vaults returns paginated results with the newest first, and listing the credentials in a vault works the same way. The latest additions are therefore at the start of the results, and the home-made sort can go.

Pagination cuts the other way for totals. A count of all customers has to go through every page, since one response may hold only part of the set. Archived records are left out unless the request passes `include_archived=true`.